**Q: Where's `speed`? I can't find it on Messages in my copy of the Anthropic Java SDK.**

A: Check your version number. The `speed` parameter came to Messages in version 2.73.0 of the Anthropic Java SDK, released on 2026-10-15, together with the `usage.speed` field, so you need 2.73.0 or later.

That release made two other changes. It added `between_tools` to the thinking types listed in model capabilities. It also began returning a Console organization's usage-tier spend cap as a spend limit, and that limit is read-only.